**Q: My reading is that when StockPilot can't pin down a promo's lift, it would rather ask a person than place the order automatically. Have I got that right?**

You have. The `forecasting` skill in Anthropic's StockPilot workshop says to default to flag-for-review over auto-order when the lift is uncertain. It reasons that the two errors are unequal: "Over-ordering on a promo is recoverable; under-ordering is a stockout during peak attention." Overstock still matters to the skill, though. If the promo's end date is known, it tells the agent to account for the post-promo dip in sales, so that the channel isn't left overstocked the week after.